"It's only five tickets," says Mei, a product manager reviewing a pilot support agent. She doubts that so small a queue could build up much history.

The baseline run in the Claude Cookbook's compaction recipe (November 24, 2025) shows the arithmetic. It uses the Anthropic Python SDK with `claude-sonnet-4-6` and no compaction. Each ticket needs 7 tool calls: fetch, classify, search the knowledge base, set priority, route, draft and mark complete. With 5 tickets, Claude makes 35 or more tool calls, and every result stays in the conversation. By ticket #5, the context holds complete details from all 4 previous tickets.

To stop carrying everything forward, Mei's team can use the `compaction_control` parameter (Anthropic SDK 0.74.1 or later), which replaces the history with a summary once token usage exceeds a threshold. The recipe recommends server-side compaction for Opus 4.6.